**Remote Control for one session while auto-connect is off**

Setting `remoteControlAtStartup` to `false` stops Claude Code from connecting Remote Control automatically at the start of interactive sessions, but it doesn't block Remote Control altogether. You can leave the setting at `false` and still launch a single session with Remote Control on, unless `disableRemoteControl` has turned the feature off entirely. To get that one connected session, start Claude Code with the `--remote-control` flag.